**Debugging an agent's MCP connection in Claude Managed Agents, and I'd like to test the OAuth credential separately from everything else. Does the API offer that?**

Yes, the McpOauthValidate operation validates an MCP OAuth credential stored in a vault, the container where Anthropic manages credentials on your behalf. Send a `POST` to the credential's path with `/mcp_oauth_validate` appended:

```
POST /v1/vaults/{vault_id}/credentials/{credential_id}/mcp_oauth_validate
anthropic-version: 2026-10-21
anthropic-beta: managed-agents-2026-04-01
Authorization: Bearer <key>
```

The operation is for MCP OAuth credentials, one of the kinds a vault holds next to static bearer tokens and `environment_variable` credentials. It needs both the vault ID and the credential ID, and the `anthropic-beta` header is required because Managed Agents endpoints are in beta.